A developer at a bike rental shop has a Python function that checks how many bikes are free, and she wants her agent to call it on its own. With the Claude Agent SDK for Python (package `claude_agent_sdk`), she turns it into a custom tool by decorating an async function with `@tool`.

```python
from claude_agent_sdk import tool

@tool(
    "check_stock",
    "Use when a customer asks whether bikes are available",
    {"bike_type": str, "count": int}
)
async def check_stock(args: dict) -> dict:
    return {"content": [{"type": "text", "text": "4 available"}]}
```

The decorator takes three arguments. The first, the name, is what the model sees. The second, the description, states when to use the tool and guides the model's decision. The third is the schema, written as a dict of ordinary Python types such as `str` and `int`, and it is converted automatically.